**Does telling Claude to act as a lawyer change its contract review at all, or is it just decoration?**

It changes the review, according to a reference answer in the evaluation set of the Claude Cookbook's Retrieval Augmented Generation guide (July 2, 2024). A reference answer is the expected response against which the pipeline's output is graded. This one held that giving Claude a specific role, such as General Counsel, improves its analysis of legal contracts. The role context helps Claude identify critical legal issues and risks that it might miss without one, making the analysis more thorough and valuable.

The technique is called role prompting. The claim was written for the older models of that period, when the recorded run used Claude 3 Haiku and Claude 3.5 Sonnet.